An auction house generates lot descriptions with Claude, and its developer is about to write a first query for tokens per day from the traces that the Claude API exports. Token figures appear on many rows, and he doesn't know which to include.

In OpenTelemetry tracing for the Claude API, a span is one step in a trace, and the tokens of a single request can be on several of its spans. Among the spans that the API emits, only three types belong in the total:

```text
anthropic.model_request
anthropic.compaction
anthropic.session.outcome_evaluation
```

His query filters to those names and sums `gen_ai.usage.input_tokens` and `gen_ai.usage.output_tokens`. Other API spans, such as the `anthropic.messages.create` server span, stay out so that each token is counted once. SDK client spans are added only for requests that have no API spans.